To save clutter between events, a conference-app developer plans to wipe his schedule assistant from Claude Managed Agents on Amazon Bedrock every autumn and bring the same agent back in spring. He manages it with the Anthropic Terraform provider's beta Bedrock resources.

Bringing it back is not possible after `terraform destroy`. On this platform, destroying an `anthropic_beta_bedrock_agent` archives the agent permanently. Destroying an `anthropic_beta_bedrock_memory_store` or an `anthropic_beta_bedrock_memory` deletes it.

Bedrock agents and memory stores have deletion protection, the `deletion_protection` argument, which defaults to `true`. While it is on, a destroy that includes a protected resource fails at the plan and nothing is destroyed. If he accepts the loss, he sets this on the agent and the store, applies, and only then destroys:

```hcl
deletion_protection = false
```